"Power users generate more revenue" is a circular claim, since generating revenue is what made them power users. A similar flaw affects "Users who completed onboarding have higher retention", because that group self-selected. In each case the segment is tied to the outcome under study, and the remedy is to build segments from pre-treatment characteristics instead. The `/validate-data` skill in Anthropic's knowledge-work-plugins data plugin lists this pitfall as selection bias in segmentation.